Claude Platform on AWS, combined with Enterprise Frontier Safeguards (EFS, in beta), puts storage in your hands. You bring the storage and store your own data, and your access policies and audit logging apply to it. Anthropic deletes prompts and responses promptly after two things have happened: the relevant response has been generated, and the prompts and responses are written to your bucket.